A developer moving a PHP project from an earlier release of Anthropic's SDK to version 1 will find the upgrade instructions in the Claude API docs, in the migration guide for the Anthropic PHP SDK. The migration note inside the anthropics/anthropic-sdk-php repository does not contain the procedure. It consists of a single sentence directing readers to that guide, so the Claude API docs are the place to follow the version 1 upgrade.